**Claude web search for financial analysts**

Claude with web search can serve financial analysts, according to Anthropic's announcement of the feature on March 20, 2025. The company named three kinds of information analysts can assess with it: current market data, earnings reports and industry trends. Anthropic gave two purposes for that assessment, which were making better investment decisions and informing the assumptions in financial models.